**I was about to spend an hour writing a `/deploy` command for Claude Code. Is there somewhere people share these?**

There is, and it's worth a look before you build anything. In Claude Code, skills (reusable prompts that you run as slash commands) get bundled together and shared as plugins. The `/plugin` command lets you browse what's available and install in one step:

```
/plugin
```

Scroll through the list and check whether something like your `/deploy` command already exists. Five minutes of browsing can save that hour of building. The same check makes sense for any custom command you're planning, and you may come across something useful that you weren't looking for.